**Where does the presence/temporality/experiencer scheme in clinical-note-extract come from? I need citations.**

The assertion-classes reference of clinical-note-extract, a skill in Anthropic's anthropics/healthcare repository, identifies the scheme as the ConText orthogonal-axes model: Harkema, Dowling, Thornblade, Chapman. *J Biomed Inform.* 2009;42(5):839-51. The skill uses that model as operationalized in the ShARe/SHARPn schema, for which it cites Mowery et al., CLEF 2014, and Elhadad et al., SemEval-2015 Task 14. For benchmark compatibility it adds a deterministic projection of the three axes to the i2b2 2010 assertion classes, citing Uzuner, South, Shen, DuVall. *JAMIA.* 2011;18(5):552-6.